Step 3 of the `ip-clause-review` skill, from Anthropic's claude-for-legal `ip-legal` plugin, is a clause-by-clause review. It lists eleven clause types to look for: assignment/work-for-hire, ownership of deliverables, improvements and derivatives, background versus foreground IP (pre-existing versus newly created), license grants, IP warranties, IP indemnities, moral rights waiver, open source representations, trademark use, and confidentiality/trade secrets. Claude produces a review block for every IP-relevant clause present in the agreement.